`anthropic.Anthropic()` creates the Python SDK client, and `client.messages.create` sends the request that enables Claude's text editor tool for viewing and editing files. The call below uses claude-opus-5-6, allows 1024 output tokens through `max_tokens`, defines the tool in `tools` with the optional `max_characters` truncation setting, and places the user's request about `primes.py` in `messages`.

```python
client = anthropic.Anthropic()

response = client.messages.create(
    model="claude-opus-5-6",
    max_tokens=1024,
    tools=[
        {
            "type": "text_editor_20250728",
            "name": "str_replace_based_edit_tool",
            "max_characters": 10000,
        }
    ],
    messages=[
        {
            "role": "user",
            "content": "There's a syntax error in my primes.py file. Can you help me fix it?",
        }
    ],
)

print(response)
```